**Only the customer can find out why spending was refused**

An app's monthly cap, the organization's **Monthly spend limit** and a lack of credit that can pay all lead to one identical refusal. Code can't tell them apart, because the error names no cause, and neither the cap nor the amount consumed is visible to the app. A product should therefore prompt the customer to review all three. The refusal in question is `linked_organization_spend_limit_reached`, returned for requests billed through Linked billing, a beta feature of Claude Platform.